A comic-book retailer has a catalog tagger on Cloud Run and a second worker on Google Kubernetes Engine (GKE). The developer keeps hunting for a Google switch that turns on signed identity for calls to the Claude API.

No such switch is needed for Workload Identity Federation, the exchange of a Google-signed token for a short-lived Claude API access token. Google automatically issues identity tokens to any workload with a service account attached, so attaching the right one is the whole Google-side task. On Cloud Run, Cloud Functions, App Engine, and Compute Engine (GCE), a dedicated account is attached directly:

```bash
gcloud run deploy my-service \
  --service-account inference-worker@my-project.iam.gserviceaccount.com
```

The GKE worker takes slightly different steps: GKE Workload Identity is enabled on the cluster, and the annotation `iam.gke.io/gcp-service-account` binds the Kubernetes service account to the Google one.